**I administer Claude Tag for our org and the settings look rearranged. Where is Claude's access managed, and where did the channel manager roles go?**

Both moves came with the Claude Code 2.1.302 release (October 16, 2026). Claude Tag admin settings were reorganized so that Claude's access is split across four tabs: Bundles, Connectors, Skills and plugins, and Channels. "Skills and plugins" is a single tab.

The roles are on the Roles page in organization settings. The release grouped the roles created for Claude Tag channel managers into a collapsed section placed below your organization's own roles, so look under your own roles and expand that section to see them.